Priya runs marketing for a small bakery chain and keeps her flyers and menus in Canva. She already drafts copy with Claude and wonders whether she can work on the designs from the same conversation instead of switching back and forth.

The Canva plugin, listed in the Claude plugin marketplace, is made for this. It connects Claude to Canva's MCP server, and through that connection a user can create, edit, review, resize and brand-check Canva designs through natural conversation. The link to the server is a requirement: the plugin needs to be connected to the Canva MCP server to work. With the plugin installed and that connection in place, Priya can describe what she wants done to a flyer in ordinary words.